Extended thinking answers a single need on Claude Platform: reasoning from an earlier Claude model on which adaptive thinking isn't available. The developer includes a token budget, `budget_tokens`, in each Messages API request, and the model thinks against that budget first, then begins its answer. The feature is deprecated, and Claude 4.7 and later models reject it with a 400 error, so it is not the route to thinking on newer models.